**What a user learns after brand guidelines are saved**

Two pieces of information reach the user once brand voice guidelines have been written to disk. One is the file's location, given as a full absolute path. The other is that `/brand-voice:enforce-voice`, the slash command used to start creating content with the guidelines, will locate them automatically in future sessions. Claude is instructed to give this confirmation by the guideline-generation skill, which ships in the Brand Voice plugin from Tribe AI.